**Can a Zoom App swap gallery view for its own layout? And how do I get back out?**

It can, through the Layers API in the Zoom Apps SDK, which the zoom-apps-sdk skill of the partner-built Zoom plugin (in Anthropic's knowledge-work-plugins repository) describes as the way to build immersive video layouts and camera overlays. Calling `runRenderingContext` with `view: 'immersive'` starts immersive mode, which takes the place of gallery view. When the app is done, `closeRenderingContext()` exits immersive mode.

```javascript
// Start immersive mode - replaces gallery view
await zoomSdk.runRenderingContext({ view: 'immersive' });

// Exit immersive mode
await zoomSdk.closeRenderingContext();
```